**Confirming what a previous teammate switched on**

A developer inherits a half-built meeting-notes summarizer. The handover message says that the Google Cloud project "should be set up" for Claude. His workaround so far has been to fire test requests and guess from the results.

A direct check exists. Claude Models on Google Cloud (Anthropic managed), the Claude API run by Anthropic and reached through a Google Cloud project, depends on two enabled services, and `gcloud` can list what a project has enabled:

```bash
gcloud services list --enabled --project=my-project-id
```

He replaces `my-project-id` with the real project ID and looks for two names in the output. The first is `claude.googleapis.com`, which serves the API. The second is `anthropic-managed-claude.cloudpartnerservices.goog`, which attributes usage to the Marketplace subscription. Both have to appear; if either is absent, he enables it on that project.